**Can a person use the `ant` CLI with no static API key at all? And if so, does that work on my laptop, a remote VM and our CI alike?**

Yes to the first part. `ant auth login` opens a browser, exchanges for a short-lived token and stores an OAuth profile, a saved login that later calls from Anthropic's `ant` CLI pick up automatically.

On a remote host with no browser, add a flag. The CLI prints the authorize URL and accepts the code back in the terminal:

```sh
ant auth login               # machine with a browser
ant auth login --no-browser  # remote host without one
```

CI is different. Interactive login is meant for development on your own machine. Non-interactive workloads, meaning CI, servers and containers, should authenticate with Workload Identity Federation instead.